Rust code that administers an organization through the Anthropic API works with endpoints whose paths begin `/v1/organizations/`. Such tasks include inviting people, managing users and workspaces, handling service accounts and external storage, attaching workspaces to federation rules, and setting Google project data controls. The Anthropic Rust SDK groups these calls in its beta area, reached through `client.beta().organization()`. Every call takes a single params struct with its own type, and the result arrives when the call is awaited.

```text
client.beta().organization().invites()
client.beta().organization().users()
client.beta().organization().workspaces()
client.beta().organization().service_accounts()
client.beta().organization().external_storage()
client.beta().organization().federation().rules().workspaces()
client.beta().organization().providers().google().projects().data_controls()
```